To see the checkpoint state of the Diversion plugin for the session currently under way, a Claude Code user has a dedicated command. Diversion is the Claude marketplace plugin that ties conversations to commits so that the reason for a change can be asked about, and the command that displays this state is:

```
/checkpoint-status
```